Priya runs product at a small tutoring company and has a one-line idea: let students and tutors meet on Zoom from inside her app. Her engineers want to know what to build first, how sign-in will work, and what could go wrong.

The partner-built Zoom plugin for Claude, kept in Anthropic's knowledge-work-plugins GitHub repository, includes a skill for this stage called plan-zoom-integration. Its description reads: "Turn a Zoom integration idea into an implementation plan with architecture, auth, and delivery milestones."

The description also says when the skill applies: "when you need a practical build plan, phased delivery sequence, risk list, and next-step recommendation." Priya's engineers are asking for those things. The skill's file lives at `partner-built/zoom-plugin/skills/plan-zoom-integration/SKILL.md`.